**My code deletes chats through Anthropic's Compliance API, and the response has both `id` and `claude_chat_id`. I figured `id` identifies the deletion itself and `claude_chat_id` identifies the chat. Have I got that right?**

That reading is mistaken. In `ChatDeleteResponse`, the object the Compliance API uses as the response for deleting a Claude chat, the two fields always hold the same value, namely the ID of the chat that was deleted. What separates them is their status: `id` is deprecated, and `claude_chat_id` is the field to use in its place. If your code currently reads `id`, switching it to `claude_chat_id` gives you the identical string.